**Changing an existing Managed Agents session's tools**

Swapping the tools or MCP servers of a Claude Managed Agents session that already exists is possible once the session is waiting in `idle` status. Because the new lists replace the old ones entirely, any tool that should stay has to be included again. The effect stays local to that session. The body `{"agent":{"tools":[...],"mcp_servers":[...]}}` goes to `POST /v1/sessions/$SESSION_ID`, which updates the session's `agent.tools` and `agent.mcp_servers` fields.